**Setting the title and version of an organization's design system**

Users of Claude Desktop on third-party (3P) may see `acme-design-system` where an admin wanted "Acme Design System". The readable title comes from `displayName`, and the plugin's name stands in when that field is missing. Each time the brand files change, the admin raises `version`. The `name` field repeats what `plugins[].name` says in `marketplace.json`. All of these fields belong in the plugin's own file, for example `acme-design-system/.claude-plugin/plugin.json`:

```json
{"name": "acme-design-system", "displayName": "Acme Design System", "version": "1.0.0", "description": "The Acme brand."}
```